Accept first, then create the key: that order lets a Claude Console organization linked under a Claude Enterprise parent read its own Compliance API activity with Enterprise Frontier Safeguards (EFS). A key that predates the EFS and Enterprise Data Controls terms may be rejected with "Insufficient scope: Activity Feed" or "Key not restricted to the organization". One made afterward sees only that organization and none of its siblings. The key type to create is a Console Admin API key.